**Two rosters compared: typical promptable and non-promptable products on Claude Platform**

Claude Platform gives six typical examples of promptable offerings and seven of non-promptable ones. Both groups are sorted by what end customers, the users of a developer's product, can do.

The promptable roster consists of a coding assistant, a general-purpose assistant, a model gateway or resold API access, an agent or app builder, an open-ended drafting tool, and a video generator. These products share no output format. The coding assistant turns a description of any feature, fix, or script into code and explanations. The video generator renders any scene that the customer describes. The drafting tool produces text on whatever subject the customer steers it toward, through a document request followed by edits directed at any part.

Each entry on the non-promptable roster comes with a reason:

| Reason | Products |
| --- | --- |
| Fixed output | Product descriptions, expense categorization |
| Limited instructions | Meeting recap |
| Limited output | Retail shopping assistant, travel search, airline support assistant |
| Limited instructions and output | Fraud check |

Freely worded input appears on both rosters. A traveler describing a trip writes as freely as someone describing a scene to a video generator, yet travel search returns only hotels or flights from the developer's inventory. The retail shopping assistant likewise accepts a shopper's own words and returns matching listings from the catalog. Limited output is what keeps both non-promptable.

A product can also move from one roster to the other. The meeting recap becomes promptable once end customers can get open-ended output from it, whether by opening a chat, by prompting edits to the recap, or by tailoring its instructions in their own words.